Posting another person's physical or email address, or other private information, without that person's explicit permission is unacceptable in the Claude Code Action community. So is harassment, whether public or private, along with trolling, insults, derogatory comments and personal or political attacks. Sexualized language or imagery and sexual attention or advances of any kind are also ruled out, as is any other conduct that could reasonably be seen as inappropriate in a professional setting. All of these appear as examples in the Code of Conduct of Anthropic's anthropics/claude-code-action repository.